Cache isolation in Claude prompt caching depends on the platform. On the Claude API, Claude Platform on AWS and Microsoft Foundry, caches are isolated per workspace. On Amazon Bedrock and Google Cloud, the boundary is the organization. Caches are never shared across organizations on any of them. Where isolation is per workspace, traffic for one prompt that is split across workspaces writes and reads separate entries, which lowers the hit rate even if the prompt is well built.